# `resolveSettings()` and the `policyHelper` subprocess

`resolveSettings()`, the alpha TypeScript Agent SDK function that computes effective Claude Code settings without spawning the CLI, reads MDM (device management) sources. These include the macOS plist and the Windows HKLM and HKCU registry hives. It does not execute `policyHelper`, the subprocess that an admin configures. This is one of the ways its snapshot differs from what a live `query()` session applies.